"Next step" and the signature block close the fallback proposal structure in the proposal-builder skill of Anthropic's Small Business plugin. The first is one sentence and must be an actual instruction, not "we look forward to hearing from you". The skill's example reads:

```
Sign below and I'll order the units. Lead time is 3 weeks from deposit.
```

The signature block follows, covering both parties with dates. When DocuSign routes the proposal for signing, its fields go in that block.